**What resolution should my virtual display use for Claude's computer use tool?**

*I'm new to this and figured bigger is better, so I was about to set up 4K.*

Go smaller. The recommended size depends on the kind of work:

| Workload | Resolution |
| --- | --- |
| General desktop tasks | 1024x768 or 1280x720 |
| Web applications | 1280x800 or 1366x768 |

Anything above 1920x1080 is best avoided, since it can cause performance issues, and 4K is well past that line. If you do run at a higher resolution, coordinate scaling has to be accurate. The computer use tool reports click positions in the pixel space of the screenshots you return, so your application must convert them to real screen positions whenever the two sizes differ.